**The Claude Code trust prompt with a Claude apps gateway**

The trust prompt is where Claude Code asks a developer to accept the TLS certificate that a Claude apps gateway presents on connection. When a developer sees this prompt repeatedly, the gateway's certificate is rotating per replica or per request. Two fixes are available to the operator. One is to use a stable certificate at the ingress. The other is to terminate TLS once and run the gateway replicas over plain HTTP internally.